A used-car dealership has a Python tool that writes vehicle listings through the Claude API. To spot a mistyped model ID, the developer checks `if "not found" in str(e)`, and a second check looks for the word "rate".

Searching error text is the wrong way to detect Claude API failures. Anthropic's SDKs map each HTTP status code to a typed exception class, meaning a class that stands for that status, and code should always catch those classes. Both string checks have a direct replacement in Python:

```python
try:
    msg = client.messages.create(...)
except anthropic.NotFoundError as e:    # 404, such as a bad model ID
    ...
except anthropic.RateLimitError as e:   # 429
    ...
```

TypeScript, Ruby, Java, C# and PHP have equivalent classes. The Go SDK returns a single `*anthropic.Error` for non-2xx responses, so Go code unwraps it with `errors.As` and branches on `StatusCode`.